**Denying a file that does not exist yet, without wildcards**

Sometimes a rule has to name one exact path that contains glob characters, even before the file or its folder has been created. Replacing the string with an object marked literal does this, because the entry then never acts as a pattern regardless of what is on disk. On Linux the marking does not help a `denyRead` whose path is missing at wrap time, since that deny hides nothing in that command either way. The object form belongs to the filesystem configuration of Anthropic Sandbox Runtime (srt).

```json
{ "path": "/work/*.env", "literal": true }
```